**Claude training order at Advantage Solutions**

Advantage Solutions sequenced its Claude training from the top of the organization. The executive leadership team went through it before anyone else, and the next layer of senior leaders then attended a three-hour Claude session. Anthropic's case study reports that more than 150 senior executives and leaders were trained, the CEO among them. CEO Dave Peacock gave the reason: "you can't ask an organization to transform if its leaders haven't done the work themselves."